**Q: `max_items = 0` on `anthropic_beta_vaults` fetches zero vaults, right?**

It does the opposite. In the Anthropic Terraform provider (`anthropics/anthropic`, in public beta), `max_items` is an optional Number argument on the `anthropic_beta_vaults` data source that sets the maximum number of items to fetch. If it is unset or 0, all items are fetched, so 0 behaves the same as leaving the argument out.

To cap the vault list returned in `items`, give `max_items` the upper limit you want. This block fetches at most 10 vaults:

```hcl
data "anthropic_beta_vaults" "capped" {
  max_items = 10
}
```